**We're on Claude Enterprise, and I heard we can now block files by sensitivity label, but I don't see it anywhere. Did we miss something?**

Possibly not. When Anthropic announced the public beta on November 18, 2026, it said that blocking Microsoft 365 files and email by Microsoft Purview sensitivity label was rolling out gradually on Enterprise plans, so some organizations would get it later than others. There is also a group that can't use it at all, and that group includes organizations with HIPAA-ready configurations. Your organization may simply be waiting for the rollout, or it may be one of those that the beta excludes.